**Okay, so I've got my picture encoded as a base64 string. Is there some special vision method in the Python SDK that I call to send it off?**

The Claude Cookbook image tutorial (published March 3, 2024) uses `client.messages.create` from the Anthropic Python SDK, with the image carried inside the messages. It creates a client with `Anthropic()` and passes three arguments: the model `claude-opus-5-5`, a `max_tokens` of 2048, and the message list.

```python
from anthropic import Anthropic

client = Anthropic()
message_list = [
    {
        "role": "user",
        "content": [
            {
                "type": "image",
                "source": {"type": "base64", "media_type": "image/jpeg", "data": base64_string},
            },
            {"type": "text", "text": "Write a sonnet based on this image."},
        ],
    }
]
response = client.messages.create(model="claude-opus-5-5", max_tokens=2048, messages=message_list)
```

`base64_string` stands for your encoded JPEG. The tutorial makes the same call for a local file and for an image downloaded from a URL.